**Connect an AWS role (Claude Tag)**

The **Connect an AWS role** button opens the dialog that links an IAM role in your AWS account to Claude Tag. It sits in the **Cloud roles** section of the **Federated agent access** page, under **Claude Tag** in the admin settings sidebar. An organization Owner, or an admin with full Claude Tag management permission, can use it. The dialog's **Role ARN** field takes the role's ARN, such as `arn:aws:iam::123456789012:role/ClaudeTag`, and the connection is named after the role. Roles in AWS GovCloud (US) and AWS China can't be connected.